Udemy Business MCP is the name Udemy uses in the description of its Udemy Business plugin in the Claude plugin marketplace. According to Udemy's listing, it brings the company's skills development platform directly into users' AI tools. Udemy characterizes that platform as "comprehensive" and "AI-powered." The plugin can be added to Claude from its marketplace page.